**We have far more AI ideas than we can fund. How did Cox Communications choose where to focus?**

Eric Pace, Cox Communications' Head of AI, credited a clear framework combined with governance. In Anthropic's June 25, 2026 Q&A, he said president Mark Greatrex named revenue growth, experience and expense as the focus, then gave the AI team carte blanche to find the best ways to get the benefits. Pace said most companies Cox talks to are going after efficiency AI, which he said everyone needs, but Greatrex pushed Cox to pay attention to top-line growth and experience too. According to Pace, the governance Cox had in place let the team say no to a lot of ideas and focus only on the ones it believed would drive real benefit.